Late in a migration, an engineer at a manufacturing firm tests the Claude Enterprise MCP tunnel that links Claude to a parts catalog. The stack now goes out through an HTTP forward proxy. One line of diagnostic output reports a failure, and she starts drafting an urgent ticket to the network team.

The output comes from the tunnel client's `doctor` command, which shows how the client connects to Anthropic, and the line is an `auth` line that starts with `FAIL`. Her first move is to run the command again, because a deployment at Anthropic can cause a brief failure.

If the second run also fails, she checks the forward proxy's address and the required forward proxy settings, then looks up the message among the tunnel client errors. A passing run needs an `auth` line starting with `OK` for both `relay.anthropic.com` hostnames.